Organizations on a Team or Enterprise account of Claude have a way to authorize MCP connectors centrally, and the people it is meant for are IT staff and admins. They provision connectors through their identity provider. Anthropic's name for this feature, offered on those two account types, is enterprise-managed authorization.